An independent consultant inherits a client's Mac app that embeds Zoom meetings and is asked to move it to a newer version of Zoom's toolkit. She needs to find which calls are available and to see whether anything has shifted between versions.

The Zoom plugin for Claude, in the partner-built folder of Anthropic's knowledge-work-plugins repository, points to one file for both jobs on the Zoom Meeting SDK for macOS:

```
../macos/references/macos-reference-map.md
```

Its macOS pointer file, `skills/meeting-sdk/references/macos.md`, says to use this reference map "for API discovery and upgrade drift checks." API discovery is finding the interfaces the SDK offers, which covers her first need. An upgrade drift check looks for what has changed across an upgrade, which covers her second. For general macOS Meeting SDK questions, the pointer names a different starting file, `../macos/SKILL.md`.